**A SOC-ready view of Claude usage**

Security teams that want risky Claude activity to appear next to their broader security signals, in a governed view ready for a security operations center (SOC), can use the Exaforce Agentic SOC Platform. Three kinds of Claude data flow into it: activity, chats, and files. Exaforce obtains them through the Claude Compliance API, which Anthropic provides to Claude Enterprise plans and Claude Platform customers. For Claude Platform, that API carries activity feed events but leaves out prompts and model responses.